**What happens when you run `ant auth login`**

The `login` command under `ant auth` signs you in to `ant`, the CLI for the Claude API:

```bash
ant auth login
```

Running it opens your browser. On the first sign-in there are up to two selections to make, in order. You select an organization, which applies only if you belong to more than one, and then you select a workspace.